**One role covers the worker's permissions**

Whoever set up the translation agent at a subtitle agency has been adding Google Cloud permissions one at a time, testing after each, to find what the tool-executing process needs. The agency uses Claude Models on Google Cloud (Anthropic managed).

There is a direct answer for Claude Managed Agents self-hosted sandboxes (beta) on that platform: grant the worker's Google Cloud identity `roles/claude.user` on the project. This role includes every permission a worker needs. The worker here is the program you write yourself, which calls the Environments Work endpoints with Google Cloud credentials.

One warning comes with the grant. The worker executes the agent's tool calls on the same infrastructure, so keep the worker's credentials where those tool calls cannot reach them.